**Q: Custom UI around a Zoom meeting on the web: which skill in the Zoom plugin handles it?**

The primary skill is the Meeting SDK web Component View skill, at `meeting-sdk/web/component-view/SKILL.md`. For supporting auth guidance, the companion is the OAuth skill at `oauth/SKILL.md`. This routing comes from the "Custom Meeting UI (Web)" guide in the Zoom plugin, a partner-built plugin in Anthropic's anthropics/knowledge-work-plugins repository. The guide also sets a limit on the alternative: the use case should not be routed to the Zoom Video SDK unless the user is building a non-meeting custom session product. An app that wraps a real Zoom meeting therefore goes to the Component View skill.